**Q: Is an empty `messages` array ever valid on the Messages API? A sample for threads had one and I figured it was a typo.**

It's intentional. On a message thread (beta, header `message-threads-2026-08-12`), the server keeps the conversation and a continue request carries only what's new. After a response stops with `pause_turn`, nothing is new, so you resume from that response's `id` with no messages. The relevant fields are:

```json
{
  "messages": [],
  "thread": {
    "type": "continue",
    "previous_message_id": "<paused response id>"
  }
}
```

Leave `system` and `tools` out, as on any continue request; sending either is a 400. Don't send a new `user` message while the turn is paused. Should the resume return a 404, replay the full conversation, paused response included, in a new create request.